After restarting a conversation from a copy of its settings, a TypeScript freight-quoting bot on `claude-sonnet-5` no longer carries the request options that its developer set originally. The team's Ruby service performs the same restart and keeps them.

Both services use the SDK helper for message threads, a beta feature in which the server holds the conversation and each later turn sends only new messages. The helper offers two ways to copy a thread, and they treat request options differently. `thread.fork()` copies the conversation, the fields, and the request options. `thread.params` holds only the fields and the full conversation, so the TypeScript code has to pass the request options again when it gives those params to the method that creates a helper.

Ruby is the one exception: its params include the request options, which explains why that service kept them.